**Worked example: knowing the assets before switching AI Companion off**

A developer is adding a "turn off AI" button to a Windows app built on the Zoom Meeting SDK. For reference she uses the AI Companion guide from the partner-built Zoom plugin for Claude, found in Anthropic's knowledge-work-plugins repository. AI Companion is the SDK's set of AI-powered meeting features, and the guide's summary table covers `SMART_RECORDING`, `SMART_SUMMARY` and `QUERY`.

**Step 1: note what the features produce.** Her meetings rely on two of them. With `SMART_SUMMARY`, the meeting gets an AI-written summary, delivered as a summary document. With `SMART_RECORDING`, the recording is AI-enhanced, and the resulting asset is a recording with AI insights.

**Step 2: check support and permission.** Global controls live on `IMeetingAICompanionController`, obtained from the `IMeetingService` object. The guide's code checks that turning everything off is supported, then that it can be done now.

**Step 3: decide whether to keep assets.** The call that turns features off takes a `deleteAssets` flag, which the guide's comment explains as "Keep or delete meeting assets". She wants to keep them, so she passes `false`.

```cpp
IMeetingAICompanionController* aiCtrl = meetingService->GetMeetingAICompanionController();

if (aiCtrl->IsTurnoffAllAICompanionsSupported()) {
    if (aiCtrl->CanTurnOffAllAICompanions()) {
        bool deleteAssets = false;  // Keep or delete meeting assets
        aiCtrl->TurnOffAllAICompanions(deleteAssets);
    }
}
```

**Step 4: handle non-hosts.** A user who is not the host sends a request instead:

```cpp
if (aiCtrl->CanRequestTurnoffAllAICompanions()) {
    aiCtrl->RequestTurnoffAllAICompanions();
}
```